**Writing a skill for a commerce-agents shopping or merchant agent**

To add a skill to a reference agent in anthropics/commerce-agents, an author creates a directory and describes the kind of request the skill handles. That description states the request class, and example phrases a customer or merchant might say are left out of it. It sits in frontmatter under the key `description`, next to `name`, with the skill's body written below. All of this goes into one file in the directory, `SKILL.md`, which is parsed by `parse_skill_md` from `commerce_common/skills.py`.